**Short version, please: how do I retire an unneeded CA from a Claude Enterprise MCP tunnel?**

Work in three stages:

1. Print the certificate authority (CA) fingerprint of each install of the tunnel and list them.
2. Add the fingerprint of any old CA that a proxy might still serve.
3. Have an Owner compare your list with the CAs under **Certificates** that aren't revoked.

The Owner revokes only a CA that is absent from your list. Two conditions must also hold: no CA replacement is under way, and each install that needs a tool call test passes it on the CA that stays. Requests fail immediately on any install that still uses a revoked CA. On a research preview tunnel, these stages apply only on release 3.0.0 or later.